`wait_for_idle` is one of the nine tools in the Managed Agents: MCP Server (TypeScript) quickstart, which exposes the Claude Managed Agents Sessions API and lives in Anthropic's claude-quickstarts repository. The tool turns a session's event stream into a single request/response call. The same server also has an agent allowlist, which limits what the holder of a bearer token can reach.